Routine development in the Model Context Protocol (MCP) project does not belong behind restricted access on Discord. Matters about an individual contributor may remain private, but everyday work has no such allowance. The restricted space that designated maintainers and Community Moderators use is meant to be temporary and to serve as an incident room, and on the MCP Contributor Discord that space is a private channel.